An administrator on a Claude Team or Enterprise plan can undo desktop extension allowlist choices in **Organization settings > Connectors** at two levels. To let members install any Claude Desktop extension once more, switch off the toggle labeled **Limit the desktop extensions that your team can install on their desktop.** To drop a single extension from the list, start from the three-dot menu on its row, go through **See details** if it is one the organization uploaded, and choose **Remove from allowlist**.